Aisha has two empty panels in her Windows interview app, one for the candidate and one for the interviewer's own camera. She wants to know how to put video in each.

The Canvas API of the Zoom Video SDK for Windows lets the SDK draw into a window handle. Get the user's canvas, subscribe, check for success, and unsubscribe when done:

```cpp
IZoomVideoSDKCanvas* canvas = user->GetVideoCanvas();
if (canvas) {
    ZoomVideoSDKErrors ret = canvas->subscribeWithView(
        hwnd,
        ZoomVideoSDKVideoAspect_PanAndScan,
        ZoomVideoSDKResolution_Auto
    );
    if (ret == ZoomVideoSDKErrors_Success) {
        // SDK is now rendering directly to your window!
    }
}

canvas->unSubscribeWithView(hwnd);
```

The Zoom plugin's video-sdk/windows skill shows that one pattern serves both panels: `myself->GetVideoCanvas()` gives the self preview, and `remoteUser->GetVideoCanvas()` gives the remote participant. Each is subscribed with its own window handle, an aspect and a resolution.